**I've always grabbed `content[0]` from a Claude Messages API response to get the answer. Is that still the right way?**

It isn't safe to rely on. A response's `content` holds blocks, and it can start with a thinking block, in which case `content[0]` is not the text you want. Select the block by its type instead of its position. The Claude Cookbook notebook "How to make SQL queries with Claude", which calls `claude-opus-5-5` through the Anthropic Python SDK, does it this way:

```python
sql = next(block.text for block in response.content if block.type == "text").strip()
```

Here `response` is the result of `client.messages.create(...)`. The expression walks through the blocks, takes the first one whose `type` is `"text"`, reads its `text`, and trims surrounding whitespace.